SEO by Markifact, a plugin in the Claude marketplace, includes research functions alongside its tracking of rankings, traffic and indexing. Per the listing, Markifact's SEO MCP researches three subjects: keywords, backlinks (links from other sites that point to a site) and competitors. It does this research with one of three named services: Semrush, Ahrefs or DataForSEO.